Reasoning about each tool result before the next step is available on Claude Opus 4.6 through just one of its two thinking modes. Manual extended thinking (`type: "enabled"` with `budget_tokens`) is supported on that model but does not interleave, and the `interleaved-thinking-2025-05-14` beta header, which enables interleaving for manual mode on models such as Claude Haiku 4.5, does not cover Claude Opus 4.6. The mode a Claude API developer must choose there is adaptive thinking, written `thinking: {"type": "adaptive"}`, whose depth is steered by the `effort` parameter in `output_config`.